Eight hours by default, and up to 90 days if configured, is how long an IAM Identity Center access portal session lasts before Claude Desktop on 3P with Amazon Bedrock prompts the user again inside the app, without a terminal. The first launch works similarly: a **Sign in with AWS** page appears and closes after approval in the browser. This is the behavior of in-app AWS sign-in.